Reasoning can start running after a Go service switches its Claude API model from Opus 4.8 to Claude Opus 5, even though the request never asked for it. The default changed. On Opus 4.7 and Opus 4.8, omitting the thinking configuration meant Claude did no thinking (its internal reasoning before a reply). On Claude Opus 5 the same omission runs adaptive thinking, in which Claude chooses when to reason and for how long, just as if the `OfAdaptive` variant of `anthropic.ThinkingConfigParamUnion` had been sent. The Anthropic Go SDK field involved is `Thinking` on `anthropic.MessageNewParams`.